Two placements leave refusal fallbacks inactive, without any signal, for a Go client built with a `bedrock.With...` or `vertex.With...` option. One is registering the fallback middleware after that option, and the other is supplying it on an individual call. The working arrangement in the Claude Go SDK puts `betafallback.BetaRefusalFallbackMiddleware`, which provides client-side fallbacks for Claude Fable 5.2 refusals, in the `anthropic.NewClient` arguments before the `bedrock` or `vertex` option.

```go
// Silently does nothing (names and arguments elided):
anthropic.NewClient(vertex.With..., option.WithMiddleware(betafallback.BetaRefusalFallbackMiddleware(...)))

// Works:
anthropic.NewClient(option.WithMiddleware(betafallback.BetaRefusalFallbackMiddleware(...)), vertex.With...)
```